`trace.set_tracer_provider(provider)` makes an OpenTelemetry tracer provider global, and the `anthropic` Python SDK emits its spans into that global provider. A tracer provider creates spans (timed steps with attributes) and hands them to span processors, which pass them to exporters. Register it before the first Claude API call you want traced. After that, `anthropic.Anthropic()` needs no tracing arguments. SDK tracing is in beta, so span names and attributes can change between versions.

```python
import anthropic
from opentelemetry import trace
from opentelemetry.sdk.resources import Resource
from opentelemetry.sdk.trace import TracerProvider
from opentelemetry.sdk.trace.export import SimpleSpanProcessor
from opentelemetry.sdk.trace.export.in_memory_span_exporter import InMemorySpanExporter

provider = TracerProvider(resource=Resource.create({"service.name": "otel-cookbook"}))
provider.add_span_processor(SimpleSpanProcessor(InMemorySpanExporter()))
trace.set_tracer_provider(provider)
client = anthropic.Anthropic()
```